# Decision guide: how should I show this to Claude Code?

Claude Code accepts context in several forms. Choose according to what you have in hand.

**It is visual, and words would be clumsy.** Use an image. An error dialog, a UI design, a schema diagram or a mockup is often unclear or cumbersome to describe, and Claude Code can analyze any of them, several per conversation if needed. From a mockup you can ask for matching CSS or for the HTML structure that would recreate a component. To get the picture in, drag it into the Claude Code window, paste a copied image into the CLI (`Ctrl+V`, or `Alt+V` on Windows and WSL), or state where it lives:

```text
Analyze this image: /path/to/your/image.png
```

**You want to discuss how a folder is laid out.** Use an `@` reference to the directory. It shows which files exist there, and it does not include what is inside them.

```text
What's the structure of @src/components?
```

**You want to discuss the code in a particular file.** Use an `@` reference to that file, such as `@src/utils/auth.js`. Besides the file, expect the context to gain any `CLAUDE.md` found in the file's own directory and in the directories above it.

**The data is an MCP resource.** MCP (Model Context Protocol) resources use the same `@` prefix:

```text
Show me the data from @github:repos/owner/repo/issues
```